One request drops old reasoning silently and another comes back with a 400 error, and the difference lies in what changed. If only the Claude model changed and it can't use an earlier thinking block, the block is skipped for that single request with no error. If content ahead of the block changed, whether `system`, `tools` or a previous message, a 400 error is possible on models such as Claude Sonnet 5.6. Preserved thinking treats the first case as a model switch and the second as a failed prefix check.